For teams that need to modernize a mainframe or move COBOL systems to the cloud, Anthropic presents practical approaches to both tasks in a webinar about Claude Code. The two topics fall under the heading of legacy code modernization in "Claude Code in Financial Services: From Analyzing Data to Modernizing Legacy Systems," which Anthropic offers on demand.